`--max-turns` and `--max-budget-usd` are the flags that let a `claude -p` run end on its own when it loads a Claude Code mod that submits a prompt at the end of every turn. Each such prompt starts another turn, so with neither flag the run continues until you stop it yourself. This command sets a turn limit:

```bash
claude -p "find the TODOs" --max-turns 5
```

At the limit, the mod's next prompt is refused (from v2.1.299) instead of starting a turn, and the run ends. When other people start the run, the mod should stop submitting prompts once its work is done.